How much of the avionics test-bench manual can he afford to include? A developer at a drone manufacturer has been trimming it for weeks, dropping worked examples and a large table of sensor readings so that his `claude-opus-4-6` lab assistant keeps room to work.

Inside an Agent Skill, the trimming isn't needed. A Skill is a directory on Claude's virtual machine, and its files don't consume context until they are accessed. As a result, there is no practical limit on bundled content: a Skill can include comprehensive API documentation, large datasets or extensive examples, and content that goes unused carries no context penalty.

He restores the full manual, the examples and the dataset as files beside `SKILL.md`, the Skill's main instructions, and references them there. The zero cost applies to unused files; a reference file does load into context once Claude reads it.